To work through an ML or AI paper during a literature review, Claude can be given access to the paper's full text as well as its summary and figures. It can also read related papers, which extends the review beyond the one paper it began with. The Claude marketplace connector that lists these reading abilities is Lacuna Research.